`web_search_20260209` is the `type` value that enables web search in a Claude Messages API request, paired with the `name` `web_search`. Web search is a server tool: Claude runs the search on Anthropic's infrastructure, and the cited results come back in the same response. With the Python SDK and `claude-opus-5-6`:

```python
client = anthropic.Anthropic()
response = client.messages.create(
    model="claude-opus-5-6",
    max_tokens=4096,
    tools=[{"type": "web_search_20260209", "name": "web_search"}],
    messages=[{"role": "user", "content": "What is the latest on the Mars rover?"}],
)
print(response.content)
```